# Decision guide: choosing a fix for `Request timed out` in Claude Code

Claude Code prints `Request timed out` when the connection deadline passes without an answer from the API. The request timeout defaults to 10 minutes and is adjusted in milliseconds through the `API_TIMEOUT_MS` environment variable. An isolated occurrence needs only a retry. For repeated ones, work through these questions.

**Do all requests fail, and is `API_TIMEOUT_MS` set to `0`?**
Run `claude --version`. If it reports a release earlier than v2.1.305, either update Claude Code or replace `0` with a positive number.

**Does the text continue past `Request timed out` and name an environment variable?**
Follow that instruction. If the words `No data arrived` appear, the limit that ended the request was the body idle timeout.

**Are you behind a slow network or proxy, on a version before v2.1.328?**
Take these steps in order:

1. Raise `API_TIMEOUT_MS`, for example to 20 minutes:

   ```bash
   export API_TIMEOUT_MS=1200000
   ```

2. If the request times out anyway, update to v2.1.328 or later, then set any variable that the next timeout message names.
3. If an update isn't possible, use this setting:

   ```bash
   export API_FORCE_IDLE_TIMEOUT=0
   ```

**Are timeouts frequent on an otherwise healthy network?**
Move on to Claude Code's guidance for network and connection errors.